**Where do I paste my Anthropic API key in the curl command that archives an agent on Amazon Bedrock?**

Anthropic's curl example for this call contains no Anthropic API key. It authenticates to the beta Archive Agent endpoint for Claude Managed Agents on Amazon Bedrock with AWS Signature Version 4 (SigV4), which signs the request using AWS credentials. Three options do that work:

```bash
--aws-sigv4 "aws:amz:$AWS_REGION:bedrock" \
--user "$AWS_ACCESS_KEY_ID:$AWS_SECRET_ACCESS_KEY" \
-H "x-amz-security-token: $AWS_SESSION_TOKEN"
```

The first names the region and `bedrock` for signing. The second passes the AWS access key ID and secret access key, separated by a colon. The third sends the AWS session token in the `x-amz-security-token` header. The endpoint is `POST /anthropic/v1/agents/{agent_id}/archive`.